A senior developer spends his afternoons leaving the same style comments on colleagues' code changes, and he would like those problems caught before the work reaches him.

Money Forward's engineers addressed this with automated review of pull requests (PRs), the proposed code changes that teammates review. According to Anthropic's case study, the Japanese financial software company built an internal template, based on its style guide, to integrate Claude Code into PR workflows. It then tested several options side by side, and its teams consistently found Claude Code's reviews to be the most useful.

The benefit came from the order of steps. Developers could fix issues before human review, which raised overall PR quality and made reviewers' jobs significantly easier. The approach had two parts: a template grounded in the company's own style guide, and a direct comparison of the options.